**Adding or rotating? The operation decides the OAuth classes**

Whether a Java program is adding an MCP OAuth credential to a Claude Managed Agents vault (beta) or rotating one already there determines which parameter classes it picks from the Anthropic Java SDK. Adding uses `BetaManagedAgentsMcpOAuthCreateParams`, whose refresh block is `BetaManagedAgentsMcpOAuthRefreshParams`. Rotating uses the two classes with `Update` in their names: `BetaManagedAgentsMcpOAuthUpdateParams`, whose refresh block is `BetaManagedAgentsMcpOAuthRefreshUpdateParams`.

```java
// auth value for an update
BetaManagedAgentsMcpOAuthUpdateParams.builder()
    .accessToken("xoxp-new-...")
    .expiresAt(OffsetDateTime.parse("2026-05-15T00:00:00Z"))
    .refresh(BetaManagedAgentsMcpOAuthRefreshUpdateParams.builder()
        .refreshToken("xoxe-1-new-...")
        .build())
    .build();
```